**Refusing one MCP event without triggering retries**

An endpoint sometimes sees an event it has handled already, or one that is too old to matter, and wants the MCP server to stop sending it. Most non-`2xx` answers would lead to a retry with backoff. One status is meant for this case: it fails that single delivery for good and leaves the subscription in place. In the Model Context Protocol Events Extension (SEP-3415, created 2026-10-05) that status is `410 Gone`, which servers are required to handle as non-retryable, just like `413`.